**Q: I keep reading "teacher notes, not assessment specs" for the `k12-check-for-understanding` teacher guide, and honestly I can't picture the difference. Is there an example?**

Anthropic's `k12-check-for-understanding` skill gives a pair of sentence openings to show it. This one counts as a teacher's note: "Students can locate a non-unit fraction on a number line by counting the total number of equal parts (denominator)…" Students are its subject, and the technical term "denominator" follows the plain phrase in parentheses.

The contrasting example is "Reveal whether a student can coordinate both parts of locating…" According to the skill, that sentence describes the design of the check. The teacher guide's prose fields are meant to read like the first example.